The funding-digest skill from the partner-built S&P Global plugin (anthropics/financial-services) closes its workflow with a presentation step. It instructs Claude to copy the final `.pptx` to `/mnt/user-data/outputs/`, share the slide using `present_files`, and add a verbal summary of 2–3 sentences. That summary follows the pattern "Your digest covers X rounds totaling $Y raised across [sectors]," calls out the single most notable deal with its valuation, and flags concerning trends such as down rounds or valuation compression.